Inspection of all connections gives a TLS-intercepting forward proxy more access to a Claude Enterprise MCP tunnel than exempting the tunnel client does. Under this choice the proxy can read both tokens, connect and setup, and it can send requests of its own to your MCP servers. It also takes on WebSocket requirements for `elm.relay.anthropic.com` and `maple.relay.anthropic.com`, the hostnames that the tunnel client connects to.